**Already ran `ant auth login`: must I still pass a key in PHP?**

*My laptop has a login profile from `ant auth login`, while our server has an environment variable. I'm setting up the Anthropic PHP SDK and expected to write branching code that hands a key to the constructor.*

No branching is needed. Install the official SDK with Composer, together with Guzzle:

```bash
composer require "anthropic-ai/sdk" "guzzlehttp/guzzle"
```

Then construct the client with no arguments:

```php
use Anthropic\Client;

$client = new Client();
```

`Anthropic\Client` finds its own credential. It reads `ANTHROPIC_API_KEY` from the environment, or it uses another configured credential such as an `ant auth login` profile. The same line therefore covers your laptop through the profile and your server through the variable, provided the server's variable is named `ANTHROPIC_API_KEY`.